Consignment notes at an auction house rarely tell the whole story: some lots have no known maker, and others no date. The cataloging tool left those fields out of `required`, and staff suspect that details are getting dropped.

For structured outputs on the Claude API, good practice on any model is to make each property required and to allow `null` where the input might lack a value. This helps avoid losing values. A type list that includes `null` expresses it:

```json
{
  "type": "object",
  "properties": {
    "title": { "type": "string" },
    "maker": { "type": ["string", "null"] },
    "year": { "type": ["integer", "null"] }
  },
  "required": ["title", "maker", "year"],
  "additionalProperties": false
}
```

Every record then carries all three keys, with `null` available for an unknown maker or year. There is a cost on Claude 5.5 and earlier models: properties that allow `null` count toward the limit on union types, which matters for a catalog with many nullable fields.